An IAM policy for Claude Platform on AWS is the AWS permissions document that allows a caller to use the API, and it has to grant the actions that each API capability requires. Three ingredients for writing one come from the API reference at `https://platform.claude.com/docs/en/api/claude-platform-on-aws-iam-actions.md`: the names of the IAM actions, the resource ARNs (the AWS identifiers of the resources involved), and example policies.